Knitters using a pattern-resizing app ask how many stitches to cast on for a different yarn, and the answer is full of backslashes, braces and dollar signs. The app's text view can't render them, so the developer has been stripping symbols with regular expressions and mangling the formulas.

Those symbols are LaTeX, a markup notation for math. Claude's latest models default to it for mathematical expressions, equations and technical explanations. To get plain text at the source of the problem, add this to the prompt sent through the Claude API:

```text
Format your response in plain text only. Do not use LaTeX, MathJax, or any markup
notation such as \( \), $, or \frac{}{}. Write all math expressions using standard text
characters (e.g., "/" for division, "*" for multiplication, and "^" for exponents).
```

A stitch formula can then read as width * stitches / swatch width.